Wedia's digital asset management (DAM) platform has Claude integrated so that images uploaded by clients are analyzed and described automatically. One click is enough for a user to generate metadata, which includes captions, object detection, scene description and other attributes. CTO Olivier Grenet described the feature in Anthropic's case study: "An image passes through Claude's Vision model with the click of one small, magnificent button and brings back a lot of information."